**Would the transparency log flag an access that never produced an Access Transparency event?**

No. The transparency log (beta) proves one thing: what Anthropic committed to your organization's log has not changed since. It does not prove that every access was recorded, and it does not prove that a recorded event accurately describes the access it reports. A passing verification is a statement about the integrity of committed events.

The log also leaves Access Transparency itself as it was. It does not change what Access Transparency covers, and it does not change when events arrive: they appear on your Activity Feed within 2 business days of the access.